**Higher token counts for unchanged text**

Identical text can show a larger token count after a move from Claude Opus 4.1, 4.5 or 4.6 to Claude Opus 5.6, by as much as roughly 35 percent. Cost estimates, compaction triggers and `max_tokens` values tuned for the older model need extra margin, and client-side estimates should be compared with what token counting reports. The difference comes from the tokenizer that Claude Opus 5.6 uses.